**Will the SDK namespace duplicate MCP tool names?**

*Our CRM and inventory MCP servers each expose `lookup`. I expect the helpers add the server name automatically?*

They don't; the SDK's MCP helpers keep the server's tool names. Since a custom tool's `name` must be unique within a Claude Managed Agents (beta) agent, two `lookup` declarations collide. Define the wrapper yourself under a prefixed name and have it call the server's original tool name:

```json
{
  "type": "custom",
  "name": "crm_lookup",
  "description": "Look up a customer in the CRM.",
  "input_schema": {
    "type": "object",
    "properties": { "id": { "type": "string" } }
  }
}
```

Your self-hosted sandbox worker registers `crm_lookup` and forwards each call to `lookup` on the CRM server. Avoid the reserved `mcp__` and `ant__` prefixes.